An on-call engineer could be paged twice for a single `vault_credential.refresh_failed` notification if the handler acts on every POST it gets. Claude Managed Agents webhooks may deliver the same event to an endpoint repeatedly. The remedy is to record an identifier that stays fixed across attempts and skip anything already recorded. That identifier is the top-level `event.id` of the payload (for example `whe_9d5c1f7e...`), which also arrives in the `webhook-id` header.